**New to this. What should my tool hand back so the code Claude writes can actually use the result?**

Return string data that Claude can deserialize. In programmatic tool calling on the Claude API, Claude's code in the code execution container receives your result and parses it, so a machine-readable format such as JSON works best:

```json
{
  "type": "tool_result",
  "tool_use_id": "toolu_01",
  "content": "[{\"customer_id\": \"C1\", \"revenue\": 45000}]"
}
```

Then document that output format clearly in the tool's description, including the JSON structure and field types, for example a list of objects with a string `customer_id` and a numeric `revenue`. When a result isn't parsed correctly, check both the returned string and the description.